**Several Google credentials available: which one wins?**

*My machine has Application Default Credentials configured, and my code also hands a credential to the SDK client for Claude Models on Google Cloud (Anthropic managed). Which gets used?*

The one your code passes. The client looks in a fixed order and uses the first credential it finds:

1. A token provider, meaning a function or token source that returns an access token, passed when you create the client (`token_provider` in Python).
2. A Google credentials object passed when you create the client (`credentials` in Python). The Go SDK doesn't have this option.
3. Application Default Credentials (ADC).

A token provider therefore beats a credentials object, and ADC applies only when neither was passed at client creation.